For an access report at a manufacturing firm, a developer must predict what one employee sees of the parts-lookup plugin. She belongs to both Procurement and Contractors, and the two groups have different rules.

The Claude Enterprise Plugins API lets an organization-owned plugin hold an organization-wide installation setting plus one setting for each group, meaning the role-based access control groups managed in User management. A member in one or more groups holding a setting gets the most permissive of those groups' settings, ranked `required`, `auto_install`, `available`, `not_available`. If Procurement holds `auto_install` and Contractors holds `not_available`, she gets `auto_install`: the plugin is installed and she can remove it.

A member in no group holding a setting for the plugin gets the organization-wide value. Deleting a group removes its settings from every plugin, so the report should be rerun after a deletion.